**Images in MCP tool results in Claude Code**

An image result from a Model Context Protocol (MCP) tool is shown to Claude inline, as part of the Claude Code conversation. This applies when the tool returns a PNG, JPEG, GIF, or WebP image. The inline copy isn't guaranteed to match the original, since it may be scaled down or compressed so that it fits within the model's image size limits.